**Growing a snapshot one event at a time (Python)**

Preview data in Claude Managed Agents (beta) arrives as an `event_start` announcement followed by `event_delta` text fragments, while display code usually wants a message object. The Python SDK bridges this with a function that takes the earlier snapshot (or `None`) and the new event, and builds an `agent.message` snapshot until the buffered message replaces it. Guard against a `None` result before saving into your ID-keyed `previews` dict. The function is `accumulate_managed_agents_event`:

```python
preview = accumulate_managed_agents_event(previews.get(event.event_id), event)
if preview is not None:
    previews[event.event_id] = preview
```